Two teams at a travel company share one saved itinerary agent. The prototyping team wants every new run to pick up the newest edits. Tomás, who runs nightly comparison tests, found his results shifting whenever someone edited the agent, and he started keeping a private copy of it.

The copy is unnecessary. In Managed Agents (Claude API, beta), the `agent` parameter of `POST /v1/sessions` handles both needs. A plain agent ID string pins the agent's latest version for that session, which suits the prototypers:

```json
{
  "agent": "AGENT_ID",
  "environment_id": "ENVIRONMENT_ID"
}
```

Tomás should pass an `agent` object with both the id and the version specified. His sessions then use that specific version, whichever version is the most recent, and his nightly runs all test the same agent definition.